**`accumulate(event)` and `.onCompleteFuture().join()` for async streams**

`messageAccumulator.accumulate(event)` belongs in the `subscribe()` callback when an Anthropic Java SDK client streams asynchronously from the Claude API. The call can be chained straight into `contentBlockDelta()` to print text. `MessageAccumulator` assembles a `Message` from the events, and `.onCompleteFuture().join()` waits for the stream to finish before `message()` is read.

```java
MessageAccumulator messageAccumulator = MessageAccumulator.create();

client.async().messages()
    .createStreaming(createParams)
    .subscribe(event -> messageAccumulator.accumulate(event).contentBlockDelta().stream()
        .flatMap(deltaEvent -> deltaEvent.delta().text().stream())
        .forEach(textDelta -> IO.print(textDelta.text())))
    .onCompleteFuture()
    .join();

Message message = messageAccumulator.message();
```